**How do I check which standing instructions Claude Tag has saved for a channel?**

Ask it in that Slack channel: "what do you remember about this channel?" Claude Tag, Claude working in your Slack workspace, stores standing instructions in channel memory, and that question is the way to verify them. It's useful right after you set one, for example with `@Claude remember for this channel: keep replies short, and always include a link to the source.` Saved instructions apply to everyone's threads in the channel, so the check also matters when a teammate may have set one.